**Which API spans belong in a token query**

*Writing a token-spend query over spans that the Claude API exports through OpenTelemetry. What should my filter on span name be?*

Allow exactly three names:

- `anthropic.model_request`
- `anthropic.compaction`
- `anthropic.session.outcome_evaluation`

On those spans, sum `gen_ai.usage.input_tokens` and `gen_ai.usage.output_tokens`. The filter is needed because one request's tokens can be recorded on several of its spans, so a sum over every span that has usage attributes counts some tokens more than once. Leave the SDK's `anthropic.messages.create` client spans out for any request that has API spans, since those client spans should be counted only for requests without API spans.